**The card for my tunneled MCP server says "Needs vault". Must I act on that?**

Only if the upstream server requires authentication. When it needs none, ignore **Needs vault**, and likewise **Connect** if the card shows that instead.

When the server does want OAuth or a bearer token, you have to supply it, because an MCP tunnel (research preview on Claude Platform) carries traffic to the server without authenticating to it. In the Claude Console's Create session dialog box for Claude Managed Agents, the credential lives in a vault:

- For **Needs vault**, go to **Credential vaults** and add a vault holding a credential for the URL on the card's **Resolves to** line.
- For **Connect**, click it and save a credential in a vault.